**Q: `CheckQuality()` in the Zoom plugin's `QualityMonitor` skips screen share, correct?**

Correct. In this C++ example from the Windows Meeting SDK service-quality guide of the Zoom plugin for Claude, `CheckQuality()` makes four queries, covering video and audio only. Passing `true` asks about what the local user is sending, and `false` asks about what they are receiving:

```cpp
ConnectionQuality videoSend = m_meetingService->GetVideoConnQuality(true);
ConnectionQuality videoRecv = m_meetingService->GetVideoConnQuality(false);
ConnectionQuality audioSend = m_meetingService->GetAudioConnQuality(true);
ConnectionQuality audioRecv = m_meetingService->GetAudioConnQuality(false);
```

Here `m_meetingService` is the `IMeetingService*` that the class stores. All four values are then logged under a `=== Connection Quality ===` heading, with one line for video and one for audio. The guide documents `GetSharingConnQuality` separately for screen share quality, but `CheckQuality()` never calls it.